A link-checking agent for a documentation site rewrites short URLs into full ones just before the browser loads them. The developer notices that a rewritten address loaded even though their URL rules would have rejected it.

The cause is ordering. In the browser toolset of the Anthropic Python and TypeScript SDKs (beta), the rewrite lives in an overridden `execute`, ahead of the call to the parent's `execute`. Code in that position runs after three checks:

- the URL policy
- the file policy
- `confirm`, the approval callback

Those checks saw the original input. The SDK doesn't check the changed input again, so the new address was never evaluated.

If the hook must alter input, it has to validate the new value itself. When the value is unacceptable, the hook refuses the call by raising `ToolError` in Python or throwing it in TypeScript.